**Q: Quick check on the Claude API's beta sessions API: to fetch one particular thread, I need both the session ID and the thread ID in the URL, right?**

Yes. The Get Session Thread endpoint takes both identifiers in its path, with the session first and the thread second:

```
GET /v1/sessions/{session_id}/threads/{thread_id}
```

Replace `{session_id}` with the session that the thread belongs to and `{thread_id}` with the thread you want. The method is GET. Leaving off the final `/{thread_id}` segment gives you a different endpoint, List Session Threads (`GET /v1/sessions/{session_id}/threads`), which lists a session's threads instead of retrieving a single one.